**Q: Our Go service is handed an Anthropic API key at startup, and that exact key has to be the one used. How do I give it to the client directly?**

Pass it to `anthropic.NewClient` with `option.WithAPIKey`, which comes from `"github.com/anthropics/anthropic-sdk-go/v2/option"`:

```go
client := anthropic.NewClient(
    option.WithAPIKey("your-api-key"),
)
```

In your service, the argument would be the variable holding the key you received. This form of the Anthropic Go SDK client is meant only for situations like yours, where a specific key must be injected. Otherwise, call `anthropic.NewClient()` with no arguments, which picks up credentials from `ANTHROPIC_API_KEY`, `ANTHROPIC_AUTH_TOKEN`, or an `ant auth login` profile and is the preferred setup for local development.